**Why nonprofit staff get generic answers from Claude, and two remedies one webinar teaches**

Anthropic's on-demand webinar "Claude for Nonprofits: A Staff Guide to Making Claude Useful on Day One" begins from a diagnosis. Its page describes a routine that it attributes to most nonprofit staff on Claude: something gets pasted into a chat, the reply is decent but generic, and the staff member goes back to working by hand. The cause, in the page's account, is a matter of visibility. Files, donor records and colleagues' heads hold the work that matters, and none of that is yet visible to Claude.

Two of the webinar's lessons answer this diagnosis.

The first concerns context that a staff member supplies. The session teaches how to tell Claude, once, where the person's things live and how the organization writes. The stated result is that the next draft begins from that context instead of from a blank page. The same lesson explains what memory keeps and what it doesn't.

The second concerns the software in which the work is done. The webinar shows what changes once the tool that holds a staff member's work is connected to Claude, and it shows how to make the connection. Some staff members can't connect the tool yet, and for them the session covers what to ask an admin to switch on.

The lessons differ in who has to act. Telling Claude about the organization is presented as something the staff member does, while connecting a tool may first require a request to an admin.